**`client.organization().retrieve` in the Anthropic Rust SDK**

`client.organization().retrieve` takes an `OrganizationRetrieveParams` struct and calls `GET /v1/organizations/me`. Awaiting it returns `OrganizationInfo`. The same `client.organization()` accessor in the Anthropic Rust SDK also leads to nested accessors, including `api_keys()`, `external_keys()` and `federation().issuers()`, each with methods of its own.

```rust
// params: OrganizationRetrieveParams
client.organization().retrieve(params).await // OrganizationInfo
```